An unattended scheduled run in a third-party (3P) Claude Desktop deployment won't execute certain connector tools without a person's approval, and the same tools prompt for approval in Auto mode and bypass mode. These are tools whose policy is `ask`, on connectors that the app connects to itself. With v5.11492.0, released on 2026-11-12, it stopped mattering whether the policy identified the connector by its URL or by its name.